**Giving a User-role member one admin area in Claude Enterprise**

Suppose someone on the built-in User role should handle billing for a Claude Enterprise organization. That access can't be layered onto User, nor onto Admin, Owner or Primary Owner. The person has to be switched to a custom role and placed in a group whose assigned role includes what they need, and the switch takes away what the built-in role gave them. The constraint exists because admin permissions work only for custom role members.